`BetaWebhookSessionOutcomeEvaluationEndedEventData` belongs to the Claude API's beta webhooks and covers the end of a session's outcome evaluation. Its `type` field holds `"session.outcome_evaluation_ended"`. The remaining fields, all strings, are `session_id`, `organization_id`, `workspace_id` and `id`. Because `id` is deprecated on webhook event data, `session_id` is the field to use for the session.

```text
type: "session.outcome_evaluation_ended"
organization_id: string
session_id: string
workspace_id: string
id: string
```